`slack_app_manifest.yaml` defines the Slack app for the Claude Cookbook's data analyst bot, a Python bot built on Claude Managed Agents. The manifest turns on the required scopes and Socket Mode, in which Slack delivers events over a WebSocket so that no public URL is needed. To use it, choose Create New App → From a manifest in Slack, paste the file's contents, and install the app to your workspace. Then run `/invite @databot` in a channel where you want the bot.